**`build_options()` and `_build_options()`**

`build_options()` in `01-guided-demo/agent.py` and `_build_options()` in `02-breakouts/_shared/agent_base.py` are one options-building pattern intentionally implemented twice in `anthropics/agent-sdk-workshop`, the Python Claude Agent SDK workshop. The first is the readable version, with minimal abstraction, every toggle inline and comments throughout. The second is the generalizable version: it takes any config module, validates it and translates categories to tool names.